**`Anthropic.MessageParam` is a union in the TypeScript SDK v1**

`Anthropic.MessageParam`, the type of a request message for the Claude API, was one interface in earlier releases. In `@anthropic-ai/sdk` v1 (API version `2026-10-21`) it is `UserMessageParam | AssistantMessageParam | SystemMessageParam`. An interface can't extend a union, and a class can't implement one, so such declarations need rewriting. A type alias works:

```typescript
// Before
interface StoredMessage extends Anthropic.MessageParam {
  id: string;
}

// After
type StoredMessage = Anthropic.MessageParam & { id: string };
```

The alternative is to name the type of a single role, such as `UserMessageParam`.